Knowledge workers and engineers follow the same progression in different places, according to Anthropic's guide "Deploying Claude across your organization." Both begin in chat, which counts as Level 0 for everyone. Engineering then makes its climb in Code, while knowledge work moves through Levels 1 to 4 in Claude Cowork. The guide lays out this division as part of its five-level Claude Cowork maturity model.